**What do I change `"ephemeral"` to for a longer-lived Claude cache?**

*I use prompt caching on the Claude Messages API and assumed a longer lifetime needs a different cache type.*

Leave `type` alone. The lifetime is set by a separate key, `ttl` (time to live), inside the same `cache_control` object:

```json
"cache_control": {
  "type": "ephemeral",
  "ttl": "1h"
}
```

Without `ttl`, an entry gets the default lifetime of 5 minutes. With `"ttl": "1h"`, it lasts one hour. Anthropic charges extra for the 1-hour duration, so it is best kept for prompts that are reused less often than every 5 minutes but more often than hourly. You can use it on every platform that supports prompt caching, including the Claude API, Amazon Bedrock, Claude Platform on AWS, Claude Models on Google Cloud and Microsoft Foundry.